**Can I keep reading `data.id` in my Claude API webhook handler?**

*My handler for Claude API beta webhooks grabs `data.id` to find out which resource an event is about. It's handy because it works for every event type. Any reason to change it?*

Yes: that field is deprecated. The `id` inside webhook event data holds the ID of the resource named by the prefix of the data's `type`, meaning a session for `session.created` or an agent for `agent.archived`. The replacement is the field named for the event's resource, for example `session_id` on a session event and `agent_id` on an agent event. The top-level `id` on the `BetaWebhookEvent` is a separate field, the unique event identifier, and is not the one that's deprecated.

```python
data = payload["data"]
session_id = data["session_id"]  # instead of data["id"] on a session event
```